Flipping a switch after the fact does not change who can see a design system moved from standalone Claude Design (claude.ai/design) to Claude. One that arrived shared remains so until a person who manages it ends the sharing. One that arrived limited to its owner and people added by name is not opened up by enabling the setting afterward. The outcome depends on whether Organization-wide sharing was on or off during the move.